**`client.setAudioParams` in the RTMS gap-filling recorder**

`client.setAudioParams` configures the audio format that an `@zoom/rtms` client receives. In the gap-filling audio recording example of the Zoom plugin's RTMS skill, it is called with five values: `codec: 1` selects L16 (PCM), `sampleRate: 1` selects 16 kHz, `channel: 1` selects mono, `dataOpt: 1` selects the mixed stream, and `duration: 20` sets 20 ms chunks. The call comes before `client.join(payload)`.

```javascript
client.setAudioParams({
  codec: 1,          // L16 (PCM)
  sampleRate: 1,     // 16kHz
  channel: 1,        // Mono
  dataOpt: 1,        // Mixed stream
  duration: 20       // 20ms chunks
});
```